**Configuration of a `compact` hook in Claude Code**

A `SessionStart` hook with the matcher `compact` belongs in `.claude/settings.json` in the project root. It re-injects context after compaction, the summarizing that Claude Code performs when the context window fills up. This version prints a fixed reminder about project conventions and recent work:

```json
{
  "hooks": {
    "SessionStart": [
      {
        "matcher": "compact",
        "hooks": [
          {
            "type": "command",
            "command": "echo 'Reminder: use Bun, not npm. Run bun test before committing. Current sprint: auth refactor.'"
          }
        ]
      }
    ]
  }
}
```

The `echo` is only one option. Any command that produces dynamic output can take its place, such as `git log --oneline -5`, which shows recent commits.